# Code review: contradictory hints on an MCP tool

A pull request adds this tool to a server built against the Model Context Protocol (MCP) specification, version 2026-07-28. The tool appends a new line to a log each time it runs. Its `annotations` field holds a `ToolAnnotations` object, the optional hints that describe a tool to clients.

```json
{
  "name": "append_log_line",
  "inputSchema": {
    "type": "object",
    "properties": { "line": { "type": "string" } },
    "required": ["line"]
  },
  "annotations": {
    "readOnlyHint": true,
    "destructiveHint": false,
    "idempotentHint": true
  }
}
```

**`readOnlyHint` is wrong.** A value of `true` claims that the tool leaves its environment unmodified, and this tool writes to a log. Set it to `false`, which is also the default.

**The other two hints currently say nothing.** `destructiveHint` and `idempotentHint` are meaningful only when `readOnlyHint == false`. As submitted, both carry no meaning. They start to count once the first problem is fixed.

**Keep `destructiveHint: false`.** That value means the tool performs only additive updates, which matches appending. Deleting the line would bring back the default of `true`, which says that the tool may perform destructive updates.

**`idempotentHint` should be `false`.** A value of `true` says that repeated calls with the same arguments have no additional effect on the environment. Two identical calls here write two lines. The default is `false`, so removing the property also works.

The corrected block:

```json
"annotations": {
  "readOnlyHint": false,
  "destructiveHint": false,
  "idempotentHint": false
}
```

This bug shows why annotations are only hints: the submitted version described a writing tool as read-only. Clients should never make tool use decisions from annotations sent by untrusted servers.